**A failed review with no failure line**

A run of the Claude Cookbook's scheduled repository reviewer can exit non-zero with neither a completion line nor a failure line in its output. That pattern fits a failure without a terminal result, for example a connection that never opened or a CLI process that was killed partway through. The Claude Agent SDK for Python raises a different exception type for those cases. The reviewer prints its failure line only from a handler for one class, and these exceptions pass by it. That handler is `except ResultError`.